A language-tutoring app starts a new agent session for every lesson. To keep continuity, the developer saves a summary in his own database after each lesson and pastes it into the next prompt. He would like the agent to retain what it learned about a student between lessons.

Claude Managed Agents (beta) offers memory stores for this. A memory store provides persistent cross-session memory, and it is attached to a session as a resource of `type: "memory_store"`, alongside any files or GitHub repositories. Attaching the same store to each of a student's lessons carries the memory from one session to the next.

A session can have a maximum of 8 memory stores. One store for the student's progress and one for shared teaching notes fits easily, while attaching a store for each of thirty classmates to a single session would exceed the limit.